**My paper's experiments used Claude Sonnet 3.7 and Claude Haiku 3.5. Can I still reproduce them?**

Both models were retired on February 19, 2026, in different ways. All requests to Claude Sonnet 3.7 (`claude-3-7-sonnet-20250219`) began returning an error. For Claude Haiku 3.5 (`claude-3-5-haiku-20241022`), requests on the Claude API began returning an error, but at that date the model remained available on Amazon Bedrock and Google Cloud. Your situation had its own route: researchers could request ongoing access through the External Researcher Access Program. For work that doesn't depend on the original models, Anthropic recommended upgrading from Sonnet 3.7 to Claude Sonnet 4.6 and from Haiku 3.5 to Claude Haiku 4.5.